**Questions and answers on a Bedrock agent's web_fetch settings in Terraform**

These answers concern `anthropic_beta_bedrock_agent`, the data source in the Anthropic Terraform provider for a Managed Agents agent on Amazon Bedrock. Every path below is read-only and sits under `tools.agent_toolset_20260401.configs.web_fetch`.

**Where is the permission policy for running the tool?**
It is in `permission_policy`, the permission policy for tool execution. Its nested attributes are `always_allow`, `always_ask` and `auto`, and none of them has documented fields.

**Which attribute governs URLs found in search or fetch results?**
That is `url_sources.server_tool_results`. It states which of the web_search and web_fetch tools' results contribute URLs that may be fetched. If it was not set, it is null, and results from both tools are allowed.

**What can appear inside `server_tool_results`?**
It has four nested attributes: `all`, `except`, `none` and `only`. The attribute for custom tools, `url_sources.client_tool_results`, has exactly the same four. In both places, `all` and `none` come with no documented fields.

**How are particular custom tools shut out as URL sources?**
The list at `url_sources.client_tool_results.except.tools` names the tools whose results do not contribute fetchable URLs. It takes at least 1 and at most 128 entries, and no two entries may share a name.

**Can that `except.tools` list be empty to signal that nothing is excluded?**
No, an empty list is rejected. The way to leave out no tool's results is "all".